**Could the India work reach East Africa?**

A school district officer in Rwanda has read about practice exams graded with AI in Indian classrooms and asks whether anything similar might come to her country.

According to Anthropic's customer story on the education nonprofit Pratham, the two organizations were exploring geographic expansion to Kenya, Rwanda, and communities across the Global South. They were also exploring educational digital public infrastructure, including knowledge graphs.

The tool she read about is Pratham's Anytime Testing Machine (ATM), which uses Claude to generate questions, digitize handwritten answers, grade them against rubrics and give feedback. It had completed more than 1,500 student assessments across 20 schools. Rwanda and Kenya appear in the story as places under exploration by Anthropic and Pratham, so she can treat her country as named but should not read it as a launched program.